**I just found a course called "AI Fluency for Students" on Claude Academy. What happens in the first lesson?**

The first lesson of AI Fluency for Students is titled "Welcome to AI Fluency for students", and it works as an orientation. It has two stated objectives. By the end, you should understand the content that the course covers, and you should be able to explain why AI Fluency is an essential skill for students. The lesson is built around a video that introduces the concept of AI Fluency, meaning the effective, efficient, ethical and safe use of AI, and then outlines the structure of the course ahead. The lesson closes with a short list of key takeaways.